A console line beginning with `[CC]` in the Zoom plugin's Windows Meeting SDK captions example marks a manually typed closed caption. The text reaches the listener as a `const zchar_t*`; if that pointer is not null, it is wrapped in a `std::wstring` and converted to UTF-8 for printing. The wide string and the sender's ID then go to the application through `m_onCaption(wstr, sender_id)`, provided a caption callback exists. All of this happens in the listener method `onClosedCaptionMsgReceived`:

```cpp
void ClosedCaptionControllerEventListener::onClosedCaptionMsgReceived(
    const zchar_t* ccMsg,
    unsigned int sender_id,
    time_t time
)
```